**Creating an agent is only configuration: a name, a model, a tool list. Surely the `/v1/agents` endpoint sits outside the Claude Managed Agents data-handling limits?**

It's inside them. The data-handling terms for Claude Managed Agents (beta) apply to three endpoints, and the agent endpoint is one of them:

- `/v1/agents`
- `/v1/sessions`
- `/v1/environments`

All three share the same status. None is HIPAA eligible, a rule that covers every Managed Agents sub-feature. None is eligible for zero data retention (ZDR) either, apart from self-hosted Managed Agents under Legacy ZDR. So a call that merely defines an agent is treated no differently from a call that works with a session or an environment.